**One dependency of my Claude Code plugin comes from a GitHub repo and the others are normal npm packages. Will Claude Code at least install the normal ones?**

It won't install any of them. The automatic dependency install requires that every dependency be a registry package pinned in the lockfile to an exact version. A single git, GitHub, folder, workspace or linked dependency means the plugin gets no install at all.

Download links in the lockfile have a condition too: they must use `https`, unless the link points at the installing user's own default npm registry.

The plugin still loads when the install is skipped, though parts that need the packages may not work. You can install such dependencies from a hook into `${CLAUDE_PLUGIN_DATA}`, the plugin's persistent data directory.